**Fresh jobs land in the dead-letter queue**

An event-ticketing company's worker downloads the transcript of each session that runs in the cloud. Any 404 goes to a dead-letter queue, and the newest sessions keep landing there.

The worker calls the Claude Compliance API, where cloud sessions are called remote sessions:

```text
GET /v1/compliance/apps/sessions/remote/{session_id}/messages
```

This endpoint answers 404 `Remote session not found.` while the session's `status` is `pending`, because a pending session has no transcript until it starts. That failure is temporary.

Before dead-lettering an ID, the worker should look it up with `GET /v1/compliance/apps/sessions/remote` and read its `status`. A `pending` session goes back on the queue, and the read is retried after the session leaves that status. The same message also covers missing, deleted and unreadable sessions, so the status check has to come first.